Claude Console access on Claude Platform on AWS is federated through AWS IAM. Assume an IAM role that has the `aws-external-anthropic:AssumeConsole` permission, open the Claude Platform on AWS service page, select **Admin** or **Developer**, and click **Sign in**. The AWS Console issues a JWT and redirects you to `platform.claude.com`. Your Claude Console user is provisioned just-in-time the first time you sign in.